# Impact stories in program data: donors, funders and Claude's visualization suite

A nonprofit's program records already contain stories about its impact. A visualization suite is a set of files that Claude creates from those records to bring the stories out, such as an Excel dashboard with several analysis sheets and a PowerPoint presentation with charts. The formats serve several readers: a board member can grasp them at a glance, a donor finds them inspiring, and a funder reads them as evidence of the organization's capacity.

Two of these readers supply money, yet they look for different things. Major donors seek impact narratives and return on investment. A deck that Claude prepares for them should tell what the programs achieved and what came back from the funds put in. Grant officers need evaluation data and sustainability metrics. Material for them should foreground how results were measured, for instance pre-test and post-test averages and knowledge gains, alongside whatever sustainability measures the organization tracks.

Consider a health nonprofit with quarterly figures for its Mental Health First Aid program. For a major donor, it would ask Claude to frame the numbers as a narrative of impact. For a grant officer, it would ask Claude to draw on the same upload and lead with the evaluation results.

Either piece can begin from the data on hand today. The organization uploads an XLSX or CSV file, looks at the patterns that emerge, and builds on that foundation. More complete data yields richer analysis, and Claude identifies missing values, inconsistent formats and outliers and suggests fixes before it visualizes anything.